**App Credentials in Zoom Marketplace**

App Credentials, reached through Zoom Marketplace -> Video SDK app -> App Credentials, is where a developer finds the values for `ZOOM_VIDEO_SDK_KEY` and `ZOOM_VIDEO_SDK_SECRET`. That location is given by the Zoom UI Toolkit environment-variables reference in the partner-built Zoom plugin for Claude, part of Anthropic's knowledge-work-plugins repository. Both `.env` keys share the same path, and both are required for the UI Toolkit (Video SDK).